Families share one Mac to use a bedtime-story generator, and its developer wants each child's stories kept apart. She assumes the credential that the app gets for Claude will tell her who is asking.

It won't. The app uses App Attest, which verifies a genuine iOS or macOS installation and gives the device an access token for the Claude API. The token carries no end-user identity, because App Attest identifies the app and not the person using it. Profiles, story histories and any other per-user logic have to be handled in her app.

The token is also narrow in what it allows. It is scoped to her workspace, expires after 1 hour, and can only send messages and count tokens. She obtains it through the Claude for Foundation Models Swift package, a beta that requires the OS 27 betas.